The parser in a home-repair chat assistant was written on the assumption that a reply holds only answer text. The interface also prints the short notes that the model writes between one parts lookup and the next. The team is about to adopt Claude Sonnet 5.6.

Two migration steps cover this, and both apply to Messages API code from any starting model. First, the code must handle thinking blocks, the parts of a response that carry the model's thinking. Thinking can't be disabled on Claude Sonnet 5.6, so the parser has to be ready for these blocks even when the request never asked for thinking.

Second, set the thinking display. This step is conditional: it applies if the app shows thinking text or shows the text between tool calls. The repair assistant prints notes between tool calls, so it needs both changes.